**How to build a Claude Code skill that takes positional arguments**

1. **Create the file.** Save this as `.claude/skills/migrate-component/SKILL.md`:

```yaml
---
name: migrate-component
description: Migrate a component from one language to another
allowed-tools: Bash(git status *)
---

Migrate the $0 component from $1 to $2.
Preserve all existing behavior and tests.
```

2. **Number from zero.** `$N` is shorthand for `$ARGUMENTS[N]`, the argument at position N, so `$0` is the first argument and equals `$ARGUMENTS[0]`.

3. **Run it with all three values.** `/migrate-component SearchBar JavaScript TypeScript` produces `Migrate the SearchBar component from JavaScript to TypeScript.`

4. **Try leaving one out.** `/migrate-component SearchBar JavaScript` has nothing at position 2, so `$2` remains in the text literally. Named placeholders behave differently: one such as `$issue` expands to an empty string when its position is empty. Of the two kinds, only the named placeholder counts as having received an argument in that situation.

5. **Read `allowed-tools` as a pre-approval.** The field lets Claude run `git status` commands without asking once the skill is invoked. It doesn't limit Claude to that pattern. Other tools that the migration needs stay available, governed by your permission settings.

6. **Account for auto mode.** In that mode the classifier can block a Bash or PowerShell command even when `allowed-tools` lists it, and that applies to the `Bash(git status *)` entry above.